**Q: How do I pre-approve things so Claude Code stops asking? A teammate committed some approvals to our repo, but I still get prompted after cloning it.**

Pre-approvals go in `permissions.allow`, an array of permission rule strings naming the tool uses Claude Code approves without asking. This one lets it read your `.zshrc` with no prompt:

```json
{
  "permissions": {
    "allow": ["Read(~/.zshrc)"]
  }
}
```

The key works in any settings file: user, project, local or managed. The project file has a condition that may explain your prompts. Claude Code applies `allow` rules from a project's `.claude/settings.json` only once you have accepted the workspace trust dialog for that folder, so check whether you did that for the new clone.